The record format of the ai-governance-legal plugin's `/ai-inventory` skill, an EU AI Act inventory of AI systems, lists the values for `status`, `role` and `tier` in comments on its example record. The `eu_nexus` field is true when the system is deployed, offered, or affects people in the EU/EEA.

```yaml
status: in_production          # planned | in_development | in_production | deprecated
eu_nexus: true                 # deployed, offered, or affects people in the EU/EEA
role: deployer                 # provider | deployer | importer | distributor | authorized_rep | product_manufacturer
tier: high_risk                # prohibited | high_risk | limited | minimal | gpai | gpai_systemic
```